**Q: If I paste a picture into a Cowork session, can Claude change the picture itself, or can it only look at it?**

Claude can work on the actual file. Starting with Claude Desktop v1.25927.0 (2026-08-04), Cowork added pasted and attached images to the session's uploads folder. Because the image exists there as a file, Claude can open it and edit it. The change covered both ways of sharing an image: pasting it into the composer and attaching it. So if you drop in a screenshot or a product photo and ask for a modification, Claude has the real file in the uploads folder to work with.